**Why the command has to come from your own keyboard**

Elin, who develops firmware tools, tried to save a step by arranging for her pull request to be opened without typing the command herself. Claude Code replied `Nothing started. /ship starts only from a line that you type`.

Claude Code's `/ship` (opens a pull request) and `/steward` (starts Claude's follow-up on an open one) begin only from a line that the user types. For this message, its `/steward` twin, or one that opens with `Nothing started. This line`, Elin types the command herself at the Claude Code prompt.

The session's origin matters too. If she sees `This session was started by another session`, typing the command there won't help. She needs to run `/ship` or `/steward` in a session that she started herself.